An IT lead at a firm is about to have staff clear an Office add-in's manifest on their Macs, and an analyst asks whether her past chats will vanish with it.

The `verify` skill of Anthropic's claude-for-msft-365-install plugin calls this the plugin's load-bearing claim: clearing a manifest never touches the user's chat history. The claim rests on where macOS keeps the two kinds of data. Each Office app (Excel, Word, Powerpoint) has a container at `~/Library/Containers/com.microsoft.<app>`, and inside it:

- manifests live in `Data/Documents/wef`;
- storage lives in `Data/Library/WebKit/WebsiteData`.

These are different subtrees. The skill does not leave the claim untested: it verifies it by snapshotting both trees around the operation and diffing them, and the diff should show only the manifest that was removed.